**Two different regex errors on my strict tool. What's the difference?**

*Claude API, tool defined with `strict: true`. My schema's `pattern` works in my own validator.*

Strict mode doesn't accept every regex, and the two messages flag different problems. In both, `...` stands for text that varies.

`Unsupported regex feature in pattern field: ...` means the `pattern` uses a feature that strict mode can't compile. Examples are a backreference, a word boundary, or a large `{n,m}` range. Simplify the pattern.

`Invalid regex in pattern field: ...` means the `pattern` contains a lookahead, a lookbehind, or a syntax error. Remove any lookahead or lookbehind, and fix any syntax errors.

A lookahead therefore produces the "Invalid" message, while a backreference produces the "Unsupported" one.